`usage` accompanies every response in Anthropic's Claude Messages API tool loop example and reveals how input grows once a tool has been called. Billing for the second request covers the tool, the question, the tool call and the tool result. The first response reports:

```json
{ "usage": { "input_tokens": 610, "output_tokens": 74 } }
```

The second response reports:

```json
{ "usage": { "input_tokens": 720, "output_tokens": 41 } }
```